**Q: "The workspace's customer-managed encryption key could not be reached." Does this mean somebody revoked our key?**

That message doesn't report a revoked key. It belongs to `cmek_key_unreachable`, a 503 error for customer-managed encryption keys (CMEK) which means that Anthropic couldn't reach your workspace's key. A disabled or revoked key has its own error, the 400 `cmek_key_disabled`.

For `cmek_key_unreachable`, retry the request; the message itself says to try again shortly. If the 503 continues, check that the key is available in your key management service, or contact Anthropic support.